**Deleting with an unwritten target in Git Bash**

A command like `cd out && rm -rf *` runs `rm` without writing out its target. On Windows in Git Bash, Claude Code used to ask or refuse in this case. Version 2.1.358, dated December 24, 2026, replaced the asking or refusing with a check of the command. The feature that performs this check is auto mode.